Using plain HTTP from a serverless function, a smart-contract auditing tool on Claude Platform on AWS needs to hand a customer a link to Anthropic's Verification Portal so they can connect their organization. The developer isn't sure which path or body applies there.

On Claude Platform on AWS, the enrollment link for a user profile comes from a different endpoint than the `action_urls` one. The request also needs a beta header:

```
POST /v1/user_profiles/{id}/enrollment_url
anthropic-beta: user-profiles-2026-08-18
```

The user profile's ID, which identifies the end customer, goes in the path. The request takes no body, so there is no `action` object to send. The response has the same `url` and `expires_at` fields that `POST /v1/user_profiles/{id}/action_urls` returns, so the code that shows the link and its expiry time to the customer reads the same two names.